**Sheet information and history tools in the Smartsheet connector**

The Smartsheet connector for Claude reads information about a sheet and its history with three tools. `get_sheet_summary` retrieves a sheet's summary, `get_cell_history` retrieves the history of a cell, and `get_sheet_version` retrieves a sheet's version. All three appear among the tools named on the connector's Claude marketplace page, which presents the connector as a way to analyze and manage Smartsheet data with Claude.